A subtitle-timing tool for indie filmmakers restarts itself every half hour, purely so that a startup script can pull a new Idira token before the old one lapses. Its maintainer wants the restarts gone.

In the file-based setup for Idira Secure Workload Access (SWA) and Claude Workload Identity Federation, spiffe-helper does this job. It fetches a JWT-SVID (the short-lived token holding the workload's SPIFFE ID) from the SWA Agent, writes it to a file, and replaces it before it expires. The Anthropic SDK finds the file through the `ANTHROPIC_IDENTITY_TOKEN_FILE` environment variable, set to `/run/swa-agent/anthropic/token`, and rereads it each time it needs a new access token.

The file needs tight permissions. Any process that can read it can call the Claude API as the subtitle tool, so it must be readable only by that workload.